A research software engineer at a university lab has added automated security review to a repository. A collaborator at another institution sends a change from their own copy of the project, and the check comes back failed. The engineer suspects he broke the setup. The failure is the default behavior of the Claude Security plugin for Claude Code, whose pull request review was announced in beta on Nov 24, 2026. According to Anthropic, the job of the plugin's GitHub Action fails by default on pull requests from forks, and his collaborator's copy is a fork. This differs from how the sample workflow treats Dependabot pull requests and drafts from a branch of his own repository, which pass with no scan, the drafts only until they're marked ready for review.